A developer at a furniture manufacturer wants to chart Claude Enterprise activity events on an internal dashboard. The key appears to carry the right permission, yet it doesn't let the script read the feed. It turns out that the Compliance API is off for the organization.

Compliance API scopes work only while the Compliance API is on, so holding one isn't sufficient. A scope is a named permission on an Enterprise Admin API key, and the Compliance API has four:

- `read:compliance_activities`
- `read:compliance_user_data`
- `delete:compliance_user_data`
- `read:compliance_org_data`

The dashboard needs just the first, `read:compliance_activities`, which reads the Activity Feed. The script therefore depends on two conditions: the Compliance API being on, and the key holding that scope. An organization owner can select Compliance API scopes on a key for their own organization, and the primary owner can select any scope.